A records clerk fills in PDF forms in batches, and her summary of what her custom Claude instructions do reads "This skill helps with PDFs and documents." Anthropic's November 19, 2025 guide to creating Skills uses that exact sentence as its weak example. The description field in a SKILL.md file determines when the skill activates, so the guide calls it the most critical component.

It should be written from Claude's perspective and balance specific capabilities, clear triggers, relevant context and boundaries. The guide's strong version begins "Comprehensive PDF manipulation toolkit for extracting text and tables, creating new PDFs, merging/splitting documents, and handling forms" and ends "Not for simple PDF viewing or basic conversions." That wording gives Claude specific verbs (extract, create, merge), concrete use cases (form filling, batch operations) and a clear statement of what the skill is not for.